Enterprise-managed settings in Claude Code always take effect, and a hook can't hold them back. When a managed settings file on the machine is edited, a hook can still observe the change and record it, but Claude Code disregards an exit code 2 or a `"decision": "block"` from that hook. This rule applies to `ConfigChange` hooks for the `policy_settings` source, which covers `managed-settings.json` and the files in `managed-settings.d/`.